`contact_center_variable:read:admin` views all contact center variable information in Zoom Contact Center. Its associated APIs are Get a variable, List variables, Get a variable group and List variable groups. The companion classic Zoom OAuth scope, `contact_center_variable:write:admin`, manages that information with six APIs that create, update and delete variables and variable groups. Both are entries in `classic-scopes.md`, the OAuth reference bundled with the Zoom plugin in the anthropics/knowledge-work-plugins repository.